# Scopes and inheritance in Claude Tag

Claude Tag controls what Claude can reach in Slack through bundles, which grant access such as connectors and credentials. Each bundle applies at one of three levels, called scopes. Every scope has its own page on the **Channels** tab under **Claude's access** at `claude.ai/admin-settings/claude-tag`.

| Scope | Coverage | What it receives |
| :- | :- | :- |
| **Slack** | Every connected Slack workspace and channel | The baseline set that every channel gets |
| Workspace | All channels in one Slack workspace | **Slack** bundles plus workspace-level bundles |
| Channel | One channel, public or private | **Slack** bundles, workspace bundles and the channel's own bundles |

Inheritance runs downward. A public channel with no bundle of its own still has the **Slack** baseline and whatever its workspace adds. A private channel with its own bundle has all three layers. A channel in a different workspace that has no workspace bundle gets only the baseline.

Stacked bundles can overlap, so more than one credential may cover the same request. Claude resolves this by using the credential from the narrowest scope. A channel-level credential wins over a workspace-level one, and a workspace-level credential wins over one attached on the **Slack** page.

Memory is scoped too, but by different rules. Claude Tag has no organization-wide memory, so nothing in memory corresponds to the **Slack** baseline. Each channel keeps its own notes. Workspace notes saved from public channels are read across that workspace. A private channel can read those workspace notes, but it writes only to its own store.